**Q: Which URLs do I allow-list in our HTTP client wrapper for Claude usage reporting, and does anything special have to go on the requests?**

The Usage and Cost Analytics API has two paths, and they are split by what you want to measure:

- `GET /v1/organizations/analytics/usage` returns token counts and request counts.
- `GET /v1/organizations/analytics/cost` returns cost in USD.

A report showing both tokens and dollars therefore calls both. Since the API is in beta, your wrapper must add two headers to every request, whichever path it targets. One is the beta header, with this exact value:

```text
anthropic-beta: analytics-usage-cost-2026-08-24
```

The other is an `anthropic-version` header. These two are sent in addition to your credential. Anthropic's SDK and the `ant` CLI attach both automatically, so setting them by hand matters only for direct HTTP calls.